Reaching the organization-administration endpoints of the Claude API with an OAuth token from the `ant` command-line tool depends on two conditions. First, the login must ask for a privileged scope, since the scopes requested by default include none. Second, the user's role must hold that privilege, or the server will not issue it. The scope used for these administration endpoints is named `org:admin`.